**Q: Aren't Agent Skills a proprietary Anthropic thing? Can outsiders have any say?**

Anthropic originally developed the Agent Skills format, but it is not proprietary: it was released as an open standard. A growing number of agent products have adopted it since. Outsiders can take part, because the standard is open to contributions from the broader ecosystem. Discussion happens in two places, on GitHub at https://github.com/agentskills/agentskills and on Discord at https://discord.gg/MKPE9g8aUy. If you build an agent product or write skills and want to follow or shape the format, those are the places to join.